Long context pricing and fast mode rates each change how a Claude API request is priced. On Claude Haiku 5.5, long context pricing means choosing the rates that match each request's prompt length, with cache reads and cache writes counted in that length. Fast mode rates are the ones to use whenever `usage.speed` in the response is `"fast"`.